**Restricting developers' own permission rules in Claude Code**

Permission rules in Claude Code can arrive from a developer's user file, from project or local files, or through `--allowedTools`. An administrator who wants to narrow which of those rules take effect adds a boolean beside the `permissions` object, as a sibling and not a child, in `managed-settings.json`:

```json
{
  "permissions": {
    "deny": ["Read(./secrets/**)"]
  },
  "allowManagedPermissionRulesOnly": true
}
```

That top-level boolean is `allowManagedPermissionRulesOnly`, and `true` is the value that switches the limit on.